Priyanka maintains a billing service and had started parallel work in Claude Code several different ways over one afternoon. She kept typing the same command to check progress and could not find half of what she had launched.

Claude Code has no single status command, because the right one depends on how the work was started. She now keeps this mapping on a sticky note:

- Background sessions: run `claude agents`, which opens agent view (a research preview).
- A named background subagent in the current session: type `@` and the first letter of its name.
- Anything running in the background of the current session: use `/tasks`.
- Dynamic workflows, which are scripts that run many subagents and cross-check their results: use `/workflows`.

A subagent is a delegated worker inside one session. When a check shows nothing, Priyanka first asks herself which approach she used to start the job.